**Sorry if this is obvious, but a code review flagged that our Claude request needs a "beta header." What does adding one actually buy me?**

It gives you access to something that the standard Claude API doesn't include yet. Beta headers open up experimental features and new model capabilities before they become part of the standard API.

Take `interleaved-thinking-2025-05-14` as a concrete case. Interleaved thinking is Claude reasoning between tool calls, so that each step builds on the last result. On the Messages API, Claude Opus 4.5 and Claude Haiku 4.5 have this capability in beta, and that header is required to reach it. A header can come with further conditions: these two models interleave only when the request also uses extended thinking, which is deprecated.